Three conditions have to hold before a request to the Access Transparency transparency log (beta) can succeed. First, the organization has the Compliance API enabled. Second, the request states its API version. Third, it presents a credential allowed to read compliance activities, which is the one you already use for the Activity Feed. In concrete terms, the version travels in the `anthropic-version` header, and the credential is a Compliance Access Key scoped to `read:compliance_activities`, sent in the `x-api-key` header.